**How a retry can erase a comment unseen**

A comment can disappear before anyone has had a look at it if a repeated save of its attestation is accepted. Since the Security posture page in claude.ai does not block every such save, one earlier refusal is no promise of another. The risk applies whoever makes the attempt, whether the original member or a colleague. It arises after the message about a comment that the page no longer shows for the organization, and the save should be left alone at that point.